# One workspace came back and the other stayed dark

A firm that grades student programming exercises runs two sandbox environments under self-hosted Claude Managed Agents on Kubernetes, one for practice and one for exams. After upgrading the server, the developer ran a single sandbox command, and the exam side never resumed.

Every environment gets its own sandbox chart upgrade, using that environment's Helm release name, namespace and sandbox values file. The upgrade starts the dispatcher, which manages sandboxes. With this firm's names, that means two commands:

```bash
helm upgrade cma kubernetes/chart --namespace cma -f cma-values.yaml --wait
helm upgrade cma-exam kubernetes/chart --namespace cma-exam -f cma-exam-values.yaml --wait
```

Run them only after the server chart upgrade has succeeded. One group of clusters is handled differently: on GKE 1.36.3-gke.1767000 or later with sandboxes on the `v1alpha1` API, follow the steps for that GKE version in place of these commands.